**Q: Our Claude Code jobs run with `-p` and nobody is at the keyboard, yet telemetry shows `user_permanent` and `user_reject` decisions. Who is answering these prompts?**

Possibly nobody. The `source` attribute of the `claude_code.tool_decision` OpenTelemetry event says where a permission decision came from, and automatic decisions normally appear as `"config"`. In Agent SDK and non-interactive `-p` sessions, though, a call that matches a saved rule or session grant can emit a user value instead:

* `"user_permanent"` for an allow rule in personal settings
* `"user_temporary"` for a session grant
* `"user_reject"` for a deny rule in personal settings

For these session types, a `user_` value isn't proof that a person responded to a prompt.